**Anthropic authentication in the road trip planner quickstart**

The road trip planner quickstart, found at `managed-agents/roadtrip-planner` in Anthropic's `claude-quickstarts` GitHub repository, accepts two forms of Anthropic authentication. The first is `ant auth login`, whose login is shared by the `ant` CLI and the Next.js app. The second is an API key from platform.claude.com, which takes effect once you uncomment `ANTHROPIC_API_KEY` in the project's `.env` file. Whichever you choose, the organization needs access to Claude Managed Agents, since the app is built directly on a Managed Agents session.

```bash
ant auth login
```